Editing code in a Claude Managed Agents session requires the repo's files to be present on disk. The developer provides the repository URL, may add `mount_path` and `checkout`, and hands over a token when the session is set up. This gives the agent filesystem access only; PR creation depends on the GitHub MCP server in addition. The resource type that mounts the repo is `github_repository`.